Replying first and working afterwards is the order required of an endpoint that wakes a self-hosted Claude Managed Agents worker. If the endpoint held its response until every queued item had been serviced, the webhook delivery would time out, because session runs take longer than a delivery is allowed. The endpoint therefore acknowledges the `session.status_run_started` delivery and leaves the drain (the loop that empties the environment's work queue) running in the background rather than awaiting it. One obligation remains after the response: do not let the process exit before that drain has finished.